**Q: I'm storing Connector Request Blocks from the Claude Connectors API in a table. Where's the block ID? I can't find one in the response.**

There isn't one. A Connector Request Block, which stops an organization's members from asking for one directory connector in claude.ai, has no ID of its own. The block is identified by the connector it covers, through `directory_connector.id`, the ID of that connector's listing in the connector directory.

For your table, use `directory_connector.id` as the key for each block within an organization. You get these objects from `GET /v1/organizations/connector_request_blocks`, part of the beta Connectors API for Claude Enterprise organizations.